Count back over 90 days from a certificate authority's expiry date: for some Claude Enterprise MCP tunnels, the replacement must be done by that point. An administrator who acts only when the tunnel's page in claude.ai shows its 30-day warning has already missed the window. This early deadline belongs to one certificate option, **Your own CA**, where the CA's date is visible on the tunnel's page and needs a reminder of its own.